**Claude Design and how it relates to the Claude API**

Claude Design serves frontend design work that takes place outside the Claude API. It provides a canvas and design tools, and within them Claude generates designs and iterates on them interactively. API developers, by comparison, can influence the look of generated front ends through system prompt text such as Anthropic's sample `<frontend_aesthetics>` snippet. A getting-started article for Claude Design is available at https://support.claude.com/en/articles/14604416-get-started-with-claude-design.